**How do I let a self-hosted sandbox talk to the Claude API for its own session and nothing more? Is there a working example?**

Use a proxy, and do two things together. Place the proxy outside each Claude Managed Agents (beta) sandbox and have it forward only the API calls of that sandbox's session. Then block every other route to the API.

This addresses a specific risk: code in the sandbox can call `api.anthropic.com` with its own Developer API key and send data out through features that contact other servers, such as the MCP connector.

For an example, see the NVIDIA OpenShell sandbox in the `anthropics/claude-quickstarts` repository, under `managed-agents/self-hosted-sandboxes/openshell`. It uses a spawn script, which is a script that launches one sandbox per session.